**Worked example: a production rollout of Claude Desktop to Windows and Mac staff**

An agency plans to give Claude Desktop, connected to Claude for Government, to analysts on Windows laptops and developers on Macs. Staff have no administrator rights on their machines.

**Installation.** The IT team chooses fleet deployment, the option meant for production. Intune handles the Windows laptops and Jamf handles the Macs; Configuration Manager is another example of a system that could do the job. Each system installs the app with elevated rights and pushes a configuration profile containing the bootstrap address, the setting that points the app to Claude for Government. No end user needs administrator rights for the install.

**Firewall.** The network team asks for IP ranges and learns that there are none to get: Claude for Government does not publish IP addresses for its host or its sign-in service. The team allows both by hostname, for HTTPS on port 443.

**Device software.** The developers will use Code, which runs commands with the software installed on the device, so IT makes sure that the Macs have the tools their work requires. The analysts will use Cowork and Advanced file analysis in Chat. Those run commands in the app's own virtual machine, which already includes Python.

**Updates.** Automatic updates stay on, so on both macOS and Windows the team must allow the hosts under Auto-updates in the Required egress paths list. Network policy blocks one of the update feed hosts there. The team allows `releases.claude.com` in its place, and an organization owner turns on the **Check for updates on releases.claude.com** switch on the Config page. A tenant administrator could have turned it on as well.